# The nine Claude API error types, sorted by what has to change

The Claude API pairs each of its HTTP error codes with a named error type. A useful way to learn the nine pairs is to group them by what must change before the call can succeed.

**The request must change.** A 400 carries `invalid_request_error` and points to a bad format or bad parameters. A 413 carries `request_too_large`, meaning that the request is over the size limits. A 404 carries `not_found_error`, which is broader than its name suggests: it covers an unknown endpoint, a model that is not found, and a model that is not available to the caller's organization.

**The credential or the account must change.** A 401 is `authentication_error`, raised for an API key that is invalid or missing. A 402 is `billing_error`, which signals trouble with billing or payment. A 403 is `permission_error`: the credential that was presented is not allowed to perform the operation.

None of these six codes (400, 401, 402, 403, 404 and 413) is retryable, where "retryable" means that sending the same request again is a sensible response.

**Conditions on the service side must change.** A 500 is `api_error`, an issue in Anthropic's service. A 529 is `overloaded_error`, returned while the API is temporarily overloaded. Both can be retried.

**One code falls into two groups.** A 429 is always `rate_limit_error`, and it is retryable unless a spend cap produced it. A 429 caused by too many requests behaves like the service-side pair above, while one caused by a monthly spend cap behaves like the account errors and should not be retried.